**`streamEvent` and events before `message_start`**

The `streamEvent` event on a `MessageStream` in the Anthropic TypeScript SDK has one gap: it isn't fired for anything that arrives before `message_start`. Its handler receives a snapshot, meaning the accumulated `Message`, and no snapshot exists yet at that point. The early events remain reachable in two ways, because both `for await` and `.toReadableStream()` do yield them.

```ts
// stream is the MessageStream from anthropic.messages.stream({ … })
stream.on('streamEvent', (event, snapshot) => {
  // not called for events that precede message_start
});

for await (const event of stream) {
  // includes events that precede message_start
}
```